**When Claude refuses a request in my MCP chat client, should the refused message stay in the history like any other turn?**

The Python "Build an MCP client" tutorial removes it. When the Messages API response has a `stop_reason` of `refusal`, the client tells the user that the model declined and cuts the conversation back to where it stood before the query, so a follow-up doesn't send the refused query again.

Record the history length before adding the query:

```python
history_length = len(self.messages)
self.messages.append({"role": "user", "content": query})
```

Then check each response inside the request loop:

```python
if response.stop_reason == "refusal":
    del self.messages[history_length:]
    final_text.append("[The model declined to answer; the query is not kept in history]")
    break
```

`self.messages` is the conversation list, and `final_text` collects the output shown to the user.